The OS identity broker, the operating system's built-in Microsoft sign-in component, normally renews the Entra credential for Claude Desktop on 3P silently from the device's primary refresh token. When it can no longer do so, the app prompts the user to sign in again. Silent renewal can stop, for example, when the device falls out of compliance or when the user's sessions are revoked in Entra.